The postmortem-report skill, from Anthropic's "Ship Your First Managed Agent" workshop, lists five things that a postmortem PDF must contain. The first is a headline together with a summary of three or four sentences. The fifth is a set of action items, and each of those has to name an owner team and carry a priority.